`MeetingComponentType` is an enum in the Zoom Meeting SDK for Windows that identifies which part of a meeting a quality update refers to. It has four values: a default/unknown value equal to 0, followed by values for the audio, video and screen share components. It is the type of the first parameter of the `onUserNetworkStatusChanged` callback. The Zoom plugin's service quality example gives this declaration:

```cpp
enum MeetingComponentType {
    MeetingComponentType_Def = 0,   // Default/unknown
    MeetingComponentType_AUDIO,     // Audio component
    MeetingComponentType_VIDEO,     // Video component
    MeetingComponentType_SHARE,     // Screen share component
};
```